A platform engineer named Tobias runs his team's Claude work through Google's cloud. He would like the team's workspaces and the places their telemetry is sent to be described in the same code as the rest of his infrastructure.

Version 0.4.0 of the Anthropic Terraform provider, released on 2026-12-18, made that possible. The resource types `anthropic_workspace`, `anthropic_beta_workspace`, `anthropic_telemetry_destination` and `anthropic_beta_telemetry_destination`, along with their data sources, now work with this setting:

```hcl
platform = "google_cloud"
```

While reading the release notes, Tobias finds a second workspace change in the same version. A Workspace's `safeguards_storage` gained the value `none`, which is for zero data retention. Both additions need provider 0.4.0 or later, so he upgrades to that version before writing the new workspace and telemetry destination blocks.